**Hitting your own limit in a direct message with Claude**

Late one evening a product designer is drafting interview questions with Claude in a private one-to-one Slack conversation. Claude stops and posts a message that begins:

> You've reached your individual extra usage limit, so I couldn't finish this turn.

He had assumed the work counted against a shared team allowance. With Claude Tag (Claude in Slack), a one-to-one DM runs on your own Claude account, and usage there is billed to your seat. This message appears when your own extra usage limit is the cap, which is different from a Claude Tag spend limit.

He can ask a claude.ai organization owner to raise his limit in the claude.ai admin settings under **Usage**, or wait until it resets when his next usage period starts. After either, he mentions Claude in the same thread to retry.